Dana, a developer at a small online resale shop, wants to try turning written rules into automated checks, but her company's own seller rules are still being drafted and she needs a realistic document to practice on. Anthropic's claude-cookbooks GitHub repository has one. Its content moderation recipe, titled "Content policy enforcement with Claude," includes a sample policy at this path:

```
capabilities/content_moderation/data/product_listings/policies.md
```

The file is headed "Third-Party Listing Policy — Northwind Marketplace." Northwind Marketplace is a made-up business, so these are not the rules of a real company. The file serves as example data for the recipe's goal, which is converting a written content policy into rules a program can enforce. Content moderation here means checking content against a written policy before it goes out, then publishing it, rejecting it, or sending it to a human reviewer.